A template for defect write-ups is circulating at a video-editing software company, and someone proposes having the Claude Sonnet 5 triage agent fill it in for every report. The answer format requested in the prompt drives output tokens, so the proposal has a price.

Anthropic measured a similar request in August 2026 on a 20-issue triage job on Claude Sonnet 5, with prompt caching on and three runs per instruction. The long instruction asked for a memo with six headed sections (problem summary, evidence, duplicate check, recommended label, next steps, confidence) and added "Be thorough and explicit." It used six times the output tokens of a two-line label-and-summary answer and cost 2.8 times as much as a one-line answer. The memo ran with `max_tokens` at 3,000 and the short formats at 700, and no response reached its cap. The team should weigh that multiple against who will read the memos.